A reviewer who needs to know who created a chat, when, with which model and in which project finds those details in each entry that the Claude Compliance API returns from `GET /v1/compliance/apps/chats`. Identity is in `id` (such as `claude_chat_abc123`) and `name`, timing in `created_at`, `updated_at` and `deleted_at`, and context in `user`, `model`, `project_id` (string or null), `organization_uuid`, `tags` and `href`. These entries form the `data` array, and each also includes the deprecated `organization_id`.